**Briefing: Slide Decks and Claude Design**

**Summary.** Slide decks helped turn Claude Design into a staffed Anthropic project, and they now have a starting point of their own called Claude Slides. This briefing draws on a July 24, 2026 account by Nate Parrott, the Anthropic product designer who built Claude Design.

**Role in the product's history.** Parrott first realized how compelling the tool was at an Anthropic Labs team offsite. In an idea pitch session there, everyone present threw together slides with it, frequently mid-meeting while waiting to present. According to Parrott, the Labs team decided to staff the tool because of that session, and it stopped being a side project.

**Scope.** The team no longer describes Claude Design as a product-mockup tool. It produces visual communication of any kind: decks, landing pages, one-pagers printed as a PDF, emails, animations and visuals to share on social media. Parrott calls it "one click above product design," since the visuals made with Claude exist mainly for communication and ideation.

**Claude Slides.** Decks became one of the most common things people made with Claude Design, which is why they received a dedicated entry point. There are two ways in:

- Ask for Claude Slides in any conversation with Claude.
- Start it from the Artifacts tab.

**Model dependence.** Parrott says the range and quality of Claude Design's work rise as models get better at vision. As of his article, Claude Opus 5 was Anthropic's latest Opus-class model. He described it as better than earlier Opus models at reading charts, diagrams and screenshots, and for that reason powerful in combination with Claude Design for creating presentation-worthy decks and memos.